**Choosing blocks in `differentiation.json`**

Blocks in `differentiation.json` are chosen by what the content is, not how it should look, according to Anthropic's k12-lesson-differentiation skill. `list` with `ordered: true` is for numbered sequences. `cards` is for 2–4 parallel items of roughly equal length, never long or unbalanced ones. A `table` without `headers` holds term/definition pairs, and a `table` with `headers` holds real tabular data. `workspace` is student writing space, with size `small`, `med` or `large`, or a grade-banded default.

```
{type: list, label?, ordered?, items[]}
{type: cards, items[{title, text}]}
{type: table, headers[]?, rows[[]], empty_row_height_pt?}
{type: workspace, size: small|med|large, height_pt?}
```